**More space was approved, but one laptop didn't get it**

Last week an animation agency raised the storage for Claude's working files. A storyboard artist, Renata, still sees the old limit on her nearly full laptop, and she worries that the enlargement will wipe what is there.

The agency changed `workspaceVmDiskSizeGB` (integer, 10 to 100, since 19.9903.0), the key in Claude Desktop's third-party (3P) deployments that sizes each user's workspace disk in GB. An existing disk keeps its files. It grows the next time the virtual machine (VM) starts with at least 5 GB free on the device, so Renata needs to clear that much room first.

If the administrator later wants to stop enlarging disks, the value to set is 10:

```json
{ "workspaceVmDiskSizeGB": 10 }
```

Disks that already grew don't shrink. Removing the key is not equivalent, because removal also turns off space reclaiming.